A data analyst at a furniture retailer builds her team's sales reports in a business intelligence platform and wants her AI agent to help write and query those reports, not just talk about data in general. The platform is Rill, and the Claude marketplace lists a plugin for it, also called Rill. The plugin's description reads "Skills for developing and querying projects in the Rill business intelligence platform". That covers both halves of her work: developing a project, meaning creating or changing its resources, and querying it. The Rill plugin supplies eight skills that load automatically when she works on Rill project files. It also connects over MCP (the Model Context Protocol) to a local Rill Developer server for live project status, SQL queries and data profiling.